**A 503 labeled `overloaded_error` in your logs**

Suppose a log shows HTTP 503 from the Claude API with `"type": "overloaded_error"` in the JSON body, and you want to know which handler ran. Classification in the SDKs depends on the status and the error code, so this response counts as an ordinary 5xx. In Java and PHP it is caught by `InternalServerException`, and in Ruby by `InternalServerError`. The 529 classes, `OverloadedException` in Java and PHP and `OverloadedError` in Ruby, never see it.

```java
try {
    // Claude API call
} catch (OverloadedException e) {
    // skipped for a 503
} catch (InternalServerException e) {
    // the 503 lands here
}
```